**Code review: Claude Code `managed-settings.json` for Windows developer machines**

```json
{
  "disableWindowsBashCommandSplit": true,
  "forceRemoteSettingsRefresh": true
}
```

**On `disableWindowsBashCommandSplit`.** The placement is right, since this Boolean is allowed only in managed settings. Please confirm that the machines run Claude Code v2.1.319 or later, which the key requires.

Please also confirm that our endpoint security tool matches text in process command lines, because that is the situation the key serves. It stops Claude Code from dividing a long Bash command into multiple arguments on the Git Bash command line, where a matching tool could overlook text that spans two arguments. With the default, `false`, the key doesn't prevent the split, and Git Bash puts the command back together before running it.

The cost belongs in the rollout note. A long command sent as a single argument can be truncated at about 7,000 characters or more, or at a shorter length when it has many quotes. Developers will usually see a syntax error in the Bash tool's output, such as `unexpected EOF while looking for matching`, and should ask Claude to break the command into shorter ones.

**On `forceRemoteSettingsRefresh`.** With `true` in place of the default `false`, the CLI won't start until server-managed settings are freshly fetched, and a failed fetch makes Claude Code exit without falling back to cached or empty settings. This file is a good home for the key: the block then applies on first launch, before any server-managed settings arrive, and an MDM profile would do the same. The file need not be our top-priority source, as any admin-controlled managed source can supply the `true`.

Two exemptions should go in the note as well. `claude auth` subcommands still run, which lets users fix expired credentials, and sessions that don't fetch server-managed settings start without waiting.